What began as one summarization prompt and three test contracts has become dozens of notebook cells. Oksana, a machine learning engineer, reruns them by hand and scrolls through Claude's outputs to judge which prompt version did best.

According to the Claude Cookbook guide "Summarization with Claude", a Jupyter Notebook is a great way to start prompt engineering. Once datasets get larger and prompts more numerous, it becomes important to use tooling that scales with the work. The guide uses Promptfoo, an open source toolkit for evaluating large language models, to evaluate its summaries.

Oksana can begin in the guide's `./evaluation` directory, run an evaluation there, and then look at the results. The guide returns to the notebook for that step, loading the results with pandas and charting pass rates by model and prompt. Running `npx promptfoo@latest view` after results exist displays them dynamically.